"Rate helpfulness 1-5" is the entire instruction that a home-appliance company gives the Claude judge grading its troubleshooting assistant. The developer gets a column of 3s and 4s and can't tell what an answer did wrong.

A rubric, the criteria that a judge reads while grading, should be written as concrete, checkable claims instead of vague scales. Typical claims are "the response cites at least one source from the context" and "the response does not fabricate API parameters". Each can be confirmed or rejected by reading the output.

For the appliance assistant, the rubric might become:

- The response cites at least one passage from the supplied manual.
- The response does not invent buttons or settings.
- The response addresses the error code that the customer reported.

This way of writing applies both when the rubric scores a single output (pointwise) and when it is handed to a judge comparing two outputs (pairwise).